**Our design doc has Claude on Bedrock fetching web pages and crunching numbers in a hosted sandbox, with an MCP server attached. Does anything in there need rethinking?**

On Amazon Bedrock's `bedrock-runtime` endpoint (the InvokeModel and Converse APIs), all three pieces do. Server-side tools aren't supported there, which rules out web fetch and code execution, along with web search and the advisor tool. The MCP connector is unsupported as well, and so are the other two pieces of agent infrastructure, Agent Skills and programmatic tool calling. Tool use itself does work on this endpoint, including the Bash, Computer use, Memory, and Text editor tools. Revise the design around those instead of the server-side tools.